**Q: A file with an API key ended up in our organization's Claude plugin. I uploaded a clean version, so we're fine now, right?**

Not yet. First change the key, since people may already have a copy. The same goes for a password.

Next, deal with the file. In a Claude Team or Enterprise organization, every version of a plugin is kept, so neither uploading a fix nor reverting removes a file. To remove it from all versions, delete the plugin in **Organization settings** and add it again.

If the plugin's folder is, or ever was, inside another plugin's folder, delete and re-add that outer plugin afterward as well, because its versions include the inner plugin's files.